**Requests inspected (%)**, found under **Rollout** on the Inference hooks settings page for Claude Enterprise organizations, sets the share of requests inspected by the AI security server. It runs from 0 to 100, where 0 turns inspection off and 100 inspects everything. Each request rolls once for its whole conversation turn, which means one conversation can be inspected on some turns and skipped on others. Requests and files outside the sample proceed without inspection, even with failure handling set to **Block the request**.